A `browser_state` block may accompany successful results of members other than `new_tab`, `switch_tab`, `close_tab` and `list_tabs` in the Claude API's browser use tool (`browser_toolset_20260801`). On those other members it is optional, and it lets Claude see new tab state without a `list_tabs` call. Send it when the set of open tabs, the active tab, or a title or URL changed, or when there are `state_changes` to report. Always include the full `tabs` inventory. Liberal use costs nothing, because the API doesn't render identical tab state again.